Aisha leads a support team at a tutoring platform built on the Claude API. She has looked into a case that was waiting for her organization's review and has a tentative view. She asks whether she can submit it now and revise it after a meeting tomorrow.

She can't reopen the case afterward. The Claude API's beta Respond to Review Case endpoint sends the caller's conclusion on a review case:

```http
POST /v1/compliance/review/cases/{case_id}/respond
```

A response closes the case, and a closed case can't be reopened. Aisha therefore holds her answer until the meeting is over. In the meantime she can read the case with `GET /v1/compliance/review/cases/{case_id}`. Once the conclusion is final, she sends the POST with the case's ID in place of `{case_id}`.